# Questions and answers: enabling SharedArrayBuffer under hosting and embedding constraints

These answers concern the Zoom Meeting SDK for Web and follow the reference in the partner-built Zoom plugin in Anthropic's knowledge-work-plugins repository. SharedArrayBuffer is the web API for shared memory in JavaScript, and it requires cross-origin isolation.

**My page embeds a payment gateway and third-party iframes. Is there a method that allows them?**

Document-Isolation-Policy allows embedding third-party iframes, videos and payment gateways. The server sends either `Document-Isolation-Policy: isolate-and-require-corp` or `Document-Isolation-Policy: isolate-and-credentialless`. Support is limited to Chrome/Edge 137+ on desktop.

**My app is on Vercel but isn't a Next.js project. Where do the headers go?**

They go in `vercel.json`:

```json
{
  "headers": [
    {
      "source": "/(.*)",
      "headers": [
        { "key": "Cross-Origin-Opener-Policy", "value": "same-origin" },
        { "key": "Cross-Origin-Embedder-Policy", "value": "require-corp" }
      ]
    }
  ]
}
```

**And if it is a Next.js project?**

In that case `next.config.js` defines an `async headers()` function that returns the same two headers for the pattern `'/(.*)'`.

**What if my host, like GitHub Pages, won't let me set custom headers at all?**

Use a service worker. Take `coi-serviceworker.js` from the coi-serviceworker project (github.com/gzuidhof/coi-serviceworker), put it in the root directory, and add `<script src="coi-serviceworker.js"></script>` before any other scripts. It works on static hosting without header control. Its drawbacks are slight overhead and the need for service worker support.